To confirm that its fact-checking agent can reach the internet, a student newspaper's developer wrote a health check that reads the agent's definition and looks for `web_search` and `web_fetch`. The check passes, but the agent never cites a live page.

In self-hosted Claude Managed Agents, a listed tool is not proof of a working one. Web tools have to be turned on first, and the inference provider must support them. `web_search` works with `anthropic`, `vertex`, `foundry` and a `gateway` in the `anthropic-messages` format. `web_fetch` works with the same set except `vertex`. Anywhere else, the agent runs without the tool, no error appears, and the definition keeps listing it.

On an unsupported provider or format, give the agent web access with a custom tool or an MCP server. Custom tools, MCP tools and the tools that your workers run are available with every provider.